A landscaping company's office manager wants to check everything recorded about the business after setup, so she can spot gaps.

The smb-onboard skill in Anthropic's Small Business plugin stores an owner profile under the heading `## Business context`, and its template has fifteen fields in this order: Business, Size, Top headaches, Connected tools, Country, Currency, Financial year end, Weekly cadence, Website, Brand colors, Logo, Output preference, Notion destination, Canva brand kit and Onboarded.

Several have a set shape. Size counts people including the owner, Top headaches holds three items, Weekly cadence holds a trigger phrase and day, and Onboarded is a YYYY-MM-DD date:

```markdown
- **Size:** <number of people, including owner>
- **Top headaches:** <headache 1> · <headache 2> · <headache 3>
- **Weekly cadence:** <trigger phrase and day, e.g. "weekly check-in every Monday">
- **Onboarded:** <YYYY-MM-DD>
```

Website, Brand colors and Logo are filled in only if the business has them.